**FMP: a financial data plugin for Claude**

FMP is a plugin listed in the Claude marketplace on claude.com, where it appears under the short description "Comprehensive financial market data." It supplies both real-time data and historical data, and it does so through a suite of tools. A tool, in this setting, is a named function that the plugin makes available once it has been added to Claude.

The subject matter reaches across several kinds of markets. FMP covers stocks and ETFs (exchange-traded funds). It also covers crypto, forex (foreign exchange) and commodities. Beyond these traded assets, the plugin includes SEC filings and economic indicators, and the listing ends its enumeration with "and more," so these seven areas are examples and not a closed set.

FMP's listing names two purposes for this material: financial analysis and investment research. It calls the data "trusted, institutional-quality data." Those adjectives are the listing's own characterization of the product and should be read as its claim.

Three points summarize the plugin. It is found in the Claude marketplace, it spans present and past data across asset classes, filings and economic indicators, and its listing directs it at people who analyze or research investments.